A research fellow has written that the new drug "should work about as well as the usual one", and her mentor says the sentence cannot be tested as it stands.

Section 9.1, "Statistical Hypotheses", of the NIH/FDA protocol template in Anthropic's clinical-trial-protocol skill (anthropics/healthcare repository) shows what is missing. It asks for formal and testable null and alternative hypotheses for the primary and key secondary endpoints. Each must specify the type of comparison, with superiority, equivalence or non-inferiority, and dose response given as examples, and the time period for which the endpoint will be analyzed.

The fellow picks the comparison type that matches her question, states both hypotheses and adds the analysis period. The template gives two places to insert the text, "Primary Efficacy Endpoint(s)" and "Secondary Efficacy Endpoint(s)". The skill's README cautions that generated protocols do not substitute for professional biostatistician review.